**The SEP deprecating an MCP feature we use just reached Final, so our twelve months started that day. Correct?**

No, the clock does not start when the Specification Enhancement Proposal (SEP) reaches Final. A Model Context Protocol (MCP) feature becomes Deprecated only when the specification revision carrying the deprecation edits is released as Current. Those edits include the `@deprecated` tag in `schema.ts` and the deprecation notice in the specification prose.

The minimum deprecation window, the number of months the feature must remain Deprecated, is counted from that release. When planning a migration, take the date on which that revision was released as Current and add the window that the SEP specifies, which may be longer than twelve months.